**When a subagent's report never arrives**

Technical writer Ines has Claude Code send subagents to survey a codebase, and a script of hers rejects summaries that miss her format. One survey ends with no report at all, only a note in the waiting conversation.

Her script is a `PreToolUse` hook, a handler that runs before a tool call, and it returns `permissionDecision: "deny"` for `SubagentHandback`, the tool that delivers a subagent's report. After a denial, Claude Code tells the subagent, up to three times, that its report wasn't delivered and to call the tool again. If the hook keeps denying, the subagent ends without delivering a report through this tool, and the conversation waiting on it gets a note saying so.

For a report to arrive, Ines's hook has to let one of those attempts through. Switching to `"ask"` won't give her a manual review in auto mode, because no prompt appears for this tool.